Support agents at an internet provider use a Java desktop tool that drafts replies to customer tickets. They complain that the draft box stays empty until the whole answer lands at once. The fix is streaming, where Claude's response arrives as a sequence of events while it is being generated.

In the Anthropic Java SDK, the developer builds an ordinary `MessageCreateParams` object and hands it to `client.messages().createStreaming(params)`. That call returns a `StreamResponse<RawMessageStreamEvent>`. It belongs in a try-with-resources block, and `streamResponse.stream()` exposes the events for reading.

```java
MessageCreateParams params = MessageCreateParams.builder()
    .model("claude-opus-5-6")
    .maxTokens(64000L)
    .addUserMessage("Draft a reply to a customer whose router keeps restarting")
    .build();

try (StreamResponse<RawMessageStreamEvent> streamResponse = client.messages().createStreaming(params)) {
    streamResponse.stream()
        .flatMap(event -> event.contentBlockDelta().stream())
        .flatMap(deltaEvent -> deltaEvent.delta().text().stream())
        .forEach(textDelta -> System.out.print(textDelta.text()));
}
```

The desktop tool would send each piece to its draft box in place of the console.